**How do I choose where my workspace stores data on Claude Platform on AWS? I can't work out what my Managed Agents sessions are using.**

There is nothing to choose. The setting you mean is workspace geo, which governs where data is stored at rest and where endpoint processing such as image transcoding and code execution happens. On Claude Platform on AWS it is not configurable. Claude Managed Agents sessions on that platform run with an effective workspace geo of `"us"`, currently the only workspace geo available.

Inference geo is a separate, independent setting that decides where model inference runs. It remains usable on Claude Platform on AWS for supported models, through `inference_geo` on Messages API requests or a pin in an agent's model configuration.